To put a chat, video or scheduled callback screen in front of the user, the Contact Center iOS examples in the partner-built Zoom plugin ask the service for its view controller and push it. Because the value handed back is optional, the push happens only when `if let vc` succeeds, and it goes through `navigationController?.pushViewController(vc, animated: true)`.

```swift
video.fetchUI { vc in
    if let vc { self.navigationController?.pushViewController(vc, animated: true) }
}
```

On all three services, the method that supplies this view controller is `fetchUI`.